The `k12-lesson-plan-creation` skill from Anthropic ends every output turn with exactly one closing message, defined in Step 5c. That message does three things in a fixed order. It first offers to print a paper version of classroom equipment, where the lesson's materials call for such equipment. It then asks whether the teacher is satisfied with every artifact produced. Finally, it offers 3–4 specific iteration options.